**Q: I run ad operations through PubMatic and I'm fairly new to Claude. Is there some way to get Claude to work with my PubMatic account, so I can just ask for things in plain English?**

Yes. The Claude marketplace lists a PubMatic MCP connector, an integration that links Claude to your PubMatic account. According to the listing, it lets you manage campaigns, deals, reporting, and inventory in PubMatic directly from Claude using natural language. After you connect your account, you can run reporting, troubleshoot and manage deals, and configure inventory through conversational prompts. The listing describes this as bringing "agentic AdTech into Claude." Which tools you actually get depends on your PubMatic account type, so the set of tasks varies from one account to another.